Elicitation is a spec-native Model Context Protocol (MCP) feature that lets a tool have the user confirm, pick an option or fill a short form, with zero UI code and no extra packages. The server sends a flat JSON schema and the host renders a native form. The `build-mcp-server` skill in Anthropic's mcp-server-dev plugin warns that host support is new: Claude Code shipped it in v2.1.76, and Desktop is unconfirmed. The SDK throws if the client doesn't advertise the capability, so the skill says to always check `clientCapabilities.elicitation` first and have a fallback, following `references/elicitation.md`.